**What should an alert watch for edited Claude Fable 5.2 history?**

Two signals reveal that production code changed content ahead of a thinking block: 400 errors, and `prefix_binding_mismatch` entries in `input_transformations`. A service that fails on mismatches can alert on the errors, which a retry of the same body won't clear. A service that temporarily drops the blocks, using the `thinking-binding-controls-2026-08-01` beta header and accepting that output tokens can rise, should track the entries. The fail-or-drop choice is `prefix_mismatch_behavior`, set to `"error"` by default or to `"drop_block"`.